**BetaComplianceReviewItemDetails**

`BetaComplianceReviewItemDetails` is a type in Anthropic's beta Compliance review API. It holds what is particular to one kind of review item. Review items are fetched with `GET /v1/compliance/review/items/{item_id}`, which gets a message that Anthropic flagged for an organization to review. Anthropic's API reference lists a single variant for the type:

```
BetaComplianceReviewItemDetails = BetaComplianceReviewMessageDetails
```